**Single-shot `query()` and error results (Claude Agent SDK)**

A single-shot `query()` in the Claude Agent SDK yields an error result first and only then throws in TypeScript or raises in Python. Result-handling code inside the loop has therefore already seen that result and its `total_cost_usd` estimate when the exception arrives. Connection or process failures are different: they yield no result message at all.

```typescript
try {
  for await (const message of query({ prompt: "Summarize this project" })) {
    if (message.type === "result") {
      console.log(`Running total: $${message.total_cost_usd}`);
    }
  }
} catch (error) {
  console.error(`Session ended with an error: ${error}`);
}
```